**Welcome letter to a new engineer on our Claude data assistant**

You will be working on an assistant that calls the Claude Messages API with `claude-opus-5-6`. It offers Claude two ways to run code, and most early confusion comes from treating them as one.

The first is Anthropic's code execution tool, named `code_execution`. Anthropic runs it in a sandboxed container. The second is our own Bash tool, a client tool, which means our application runs the command on a machine we control and returns the output in a `tool_result` block. Supplying both puts Claude in a multicomputer environment. In that setup Claude, `claude-opus-5-6` included, can sometimes choose the wrong tool or behave as though the two machines share state. Our system prompt therefore spells out the difference, and you should keep those lines when you edit it.

The division of labor is simple. General computation, such as statistics on numbers already in the conversation, belongs in `code_execution`. Anything that touches the user's local system, files or data belongs in our Bash tool.

Nothing crosses between the two by itself: no variable, no file, no other state. If Bash reads a local log and the sandbox must analyze it, the relevant output has to be written explicitly into the next tool call.

One timing detail will affect your handler code. When Claude calls our Bash tool and code execution together, the response contains the code execution call but not its result. Run the Bash command and send back its `tool_result`, and the sandbox result will come in a later response.